The system prompt can ask for more interleaved thinking, which is the reasoning Claude does between tool calls. One added instruction serves as an alternative to raising effort when a model such as Claude Fable 5.2 moves on from results too fast:

```text
After each tool result, reflect on what it shows and plan your next step before you act.
```

Bear in mind that Claude often omits thinking when its next call is obvious, so some gaps between calls are normal.